A developer builds a text extractor that accepts only PDF files, runs it over New England Medicaid manuals, and gets nothing back for Maine. According to `STATES.md`, the scrape checklist in the fraud-detection skill of Anthropic's anthropics/healthcare repository, some states publish Medicaid policy in other formats.

The MaineCare Benefits Manual (10-144 CMR Ch.101) has about 55 Chapter II per-service sections, all in DOCX with revision-stamped filenames. Rhode Island mixes versioned PDFs with HTML-only manuals for Physician, Pharmacy and Home Health. Outside the region, Montana's roughly 36 manuals are HTML pages at `/manuals/<slug>`, which can be enumerated through `sitemap.xml`. Arkansas shares Sections I and III across programs and posts a Section II DOCX for each program:

```
/wp-content/uploads/<SLUG>_II.docx
```

To cover these four states, the extractor has to read DOCX and HTML in addition to PDF.